Figma is on the list of platforms that the discover-brand skill of Tribe AI's Brand Voice plugin for Claude Cowork searches, because visual brand elements inform voice and tone indirectly. The skill's file search in Figma uses five queries: "brand design system", "design tokens", "brand kit", "style guide" and "component library".